Fourteen days is the default length of inactivity after which Claude Code in VS Code archives a session automatically. Automatic archiving of idle sessions was added in release 2.1.265, and it is governed by a setting introduced in that same release, named "Archive inactive sessions".